An operations manager, Kenji, is skimming a long warehouse runbook in Claude Docs, with its parts listed alongside the text. He presses Enter on one part, it opens, but his arrow keys still move through the list, and he wonders whether something broke.

Nothing did. When the list of doc tabs (the doc's own tabs) is shown beside the text, Return (Enter on Windows) or Space opens a doc tab and focus stays in the list.

To land in the text, Kenji can use a heading. The Right arrow shows what's under a row: its subtabs and, on the doc tab he's on, its headings, provided it has two or more. Return or Space on a heading moves him to that heading in the text. The Left arrow hides the rows again.